`client.messages().batches()` is the Anthropic Java SDK's entry point to the Claude Message Batches API, with `client` being the SDK client. Three of its methods cover a batch's life. `create(...)` submits the batch and returns a `MessageBatch`. `retrieve(batch.id())` fetches the batch's current state. `resultsStreaming(batch.id())` reads its results. The last two take the ID from the object that `create` returned. In the code, `params` is a built `BatchCreateParams`.

```java
MessageBatch batch = client.messages().batches().create(params);
batch = client.messages().batches().retrieve(batch.id());
// after the batch has ended:
// client.messages().batches().resultsStreaming(batch.id())
```